"The web tools don't even run in my container, so the container's network rules can't affect them." A developer of a used-camera valuation assistant reasons this way after tightening the network, then finds that lookups on a lens-review site no longer work.

The first half of the reasoning is right and the second is wrong. In Claude Managed Agents (beta), `web_search` and `web_fetch` execute on Anthropic's servers, outside the sandbox. A cloud environment with `limited` networking nevertheless applies its allowed hosts to both tools. To restore the lookups, the developer adds the review site to the environment's allowed hosts. That step does not override the other limits: each tool's own domain list and the organization's web search and web fetch settings in the Claude Console still apply, and `web_fetch` still opens only URLs that have appeared in the session.